**Improving summaries and saved notes**

When a long-running agent's conversation summaries or saved notes are less useful than hoped, the guidance given by the developer is what shapes both. Enabling a feature gets it running with default behavior, which works as a starting point, but summary quality and note usefulness depend on telling the agent what matters. This applies to two Claude API features: compaction, the beta feature that summarizes a long conversation, and the memory tool, which stores notes outside the context window.